A backend developer keeps typing `/effort low` in Claude Code for quick refactors, yet the level doesn't seem to follow his choice. Weeks ago he added a line to his `~/.zshrc` and forgot about it:

```bash
export CLAUDE_CODE_EFFORT_LEVEL=high
```

`CLAUDE_CODE_EFFORT_LEVEL` sets the effort level for supported models. It accepts `low`, `medium`, `high`, `xhigh`, or `max`, and which of these a model offers depends on that model. The variable outranks the `--effort` flag, the `/effort` command, and the `modelSettings` and `effortLevel` settings, which explains why his in-session command lost. One limit remains above it: a `maxEffortLevel` cap still applies.

To let `/effort` decide again, he removes the line from `~/.zshrc` and opens a new terminal. To pin a level for a whole terminal session, he exports the variable on purpose.